**So the Corporate Legal plugin can keep an eye on the data room and flag the uploads that matter most. Correct?**

Correct. That job belongs to dataroom-watcher, a component of the Corporate Legal plugin in the Claude marketplace. According to the listing, it monitors the virtual data room (VDR) for new document uploads and flags the new uploads that match high-priority categories. It has a second duty as well, which is posting the closing checklist status on a schedule. The trigger phrases shown for dataroom-watcher include "what's new in the data room" and "VDR updates".